**Transient failures during a Claude Code goal**

A dropped connection or an overloaded server usually resolves without your help, so it doesn't remove the completion condition you set with `/goal`. From v2.1.269 onward, Claude Code in an interactive session tries again by itself, up to three automatic retries, after which it pauses the goal. While it waits, a line tells you how long until the next attempt. That line begins with `Goal still active`.